**OTEL_METRICS_EXPORTER=console as a Claude Code telemetry test**

`OTEL_METRICS_EXPORTER=console` is the setting that the `claude-code-monitoring-guide` troubleshooting guide from Anthropic uses to test Claude Code telemetry with console output first. The guide pairs it with `OTEL_METRIC_EXPORT_INTERVAL=1000` and a short test prompt passed to `claude -p`:

```bash
export OTEL_METRICS_EXPORTER=console
export OTEL_METRIC_EXPORT_INTERVAL=1000
claude -p "test"
```

According to the guide, metric output should then appear in the console. The test is one of its solutions for metrics that do not show up in Prometheus or Grafana.